Proof that an incoming transcript really originates from Anthropic is a signature in the Standard Webhooks format, and it is present only once the Claude Enterprise organization has generated its signing secret. The transcript itself travels in the body of an HTTPS `POST` to whichever endpoint the organization configured. The service listening there, which evaluates the content and returns an allow or deny verdict, is the AI security server of Inference hooks.